**`PUT` and `DELETE` on `/rest/api/3/issue/{keyOrId}`**

`PUT /rest/api/3/issue/{keyOrId}` updates a Jira Cloud issue and returns `204` on success. Its body sets values with `{"fields":{...}}`, applies operations with `update`, or does both:

```json
{"update":{"labels":[{"add":"x"},{"remove":"y"}]}}
```

`DELETE` on the same path deletes the issue, with `deleteSubtasks=true` if it has subtasks. The `jira-api` skill in Anthropic's anthropics/claude-tag-plugins repository also lists `PUT /rest/api/3/issue/archive`, which archives issues given `{"issueIdsOrKeys":["PROJ-1"]}` and is a Premium feature.